Priya is building an internal admin form for editing the encryption keys that her organization uses with Claude. She needs to know which inputs to grey out once a key is in use by a team.

The form calls the Claude API's beta Update External Key endpoint, `POST /v1/organizations/external_keys/{external_key_id}`, which edits an external key config (an organization-level CMEK record that workspaces attach to). Its editing rules differ by field:

- `display_name`, the human-friendly name, is always editable.
- `geo`, the data residency geo, cannot be changed once any workspace references the config.
- `provider_config`, the KMS provider identity and auth coordinates, is locked under the same condition.

Her form can leave the name input open at all times and disable the other two for a referenced config. One rule is stricter: a Google Cloud key's provider and `key_name` cannot be changed at all.